A finance-minded team lead turned on second-opinion calls in his desktop agent. He then asked how to see what those consultations cost and whether caching them was worth it.

In Anthropic's computer-use-best-practices quickstart, from the claude-quickstarts repository, the experimental advisor tool lets the executor model consult a more capable advisor model. The field `advisor_caching` controls prompt caching on the advisor's side. According to the README, that caching breaks even at roughly three advisor calls per conversation, so the default value of `"5m"` suits an agent loop.

For tracking spend, the `[usage]` line printed each turn gains one extra row for every advisor call. That row shows the advisor model's tokens. They are billed separately from the executor's tokens, so the lead can read the two models' usage on their own rows.